The macOS Meeting SDK environment variables reference is a file in the Zoom plugin, a Claude plugin for planning, building and debugging Zoom integrations that lives under `partner-built/zoom-plugin` in Anthropic's knowledge-work-plugins GitHub repository. It lists six variables in a table that gives each one's requirement, purpose and origin:

```
ZOOM_SDK_KEY
ZOOM_SDK_SECRET
ZOOM_MEETING_NUMBER
ZOOM_MEETING_PASSWORD
ZOOM_ROLE
ZOOM_ZAK
```

The file's path inside the plugin is `skills/meeting-sdk/macos/references/environment-variables.md`.